Asking `claude-opus-5-6` for a streamed haiku from Go needs a model name, a `MaxTokens` value and one user message. The model name can be an ordinary string literal, and the prompt is a text block inside a user message.

```go
stream := client.Messages.NewStreaming(context.Background(), anthropic.MessageNewParams{
    Model:     "claude-opus-5-6",
    MaxTokens: 64000,
    Messages: []anthropic.MessageParam{
        anthropic.NewUserMessage(anthropic.NewTextBlock("Write a haiku")),
    },
})
defer stream.Close()
```

In the Claude API Go SDK, the struct that carries those three values is `anthropic.MessageNewParams`.